**Getting debug logs from the Claude Code process**

Troubleshooting a TypeScript Agent SDK app often means looking at what the underlying Claude Code process is doing. To send its debug logs to a file of your choosing, give the path as `debugFile`; debug mode then comes on automatically, with no second flag needed. When a specific file doesn't matter and debug mode alone is wanted, the `query()` option to use is `debug`.

```typescript
options: { debug: true }
```